**`Cmd+f` finds nothing since I turned on fullscreen in Claude Code. Is terminal search just gone now?**

It isn't gone, but it needs one extra step. Fullscreen rendering (a research preview) keeps the conversation in the terminal's alternate screen buffer, not in native scrollback, so neither `Cmd+f` nor tmux search can see it.

Press `Ctrl+o` to enter transcript mode, then press `[`. Claude Code writes the whole conversation into your terminal's native scrollback with every tool output expanded. It's now plain terminal text that `Cmd+f`, tmux copy mode, and other native tools can search or select. A long session may pause for a moment during the write.

This state holds until you leave transcript mode with `Esc` or `q`, which brings back fullscreen rendering. Pressing `Ctrl+o` again later starts fresh.